# Progress updates on the Claude Messages API

An agent built on Claude can spend a long stretch calling tools without producing an answer. Progress updates fill that gap. Each one is a brief note that Claude writes between tool calls, saying what it has just found and what it will do next. The audience is the person watching the agent work. These notes are not Claude's reasoning, and an app usually presents them as a status line so that a lengthy task doesn't appear to have stalled.

## Where the notes live

Although a progress update isn't reasoning, it travels in a thinking block. Each update gets a block of its own, and that block sits immediately ahead of the tool call it introduces. Suppose a user asks why logins fail after an hour. After reading `auth.py`, Claude might note that tokens last an hour and that it is checking whether `session.py` refreshes them. That note arrives directly before the call that reads `session.py`.

## Why an app may see nothing

With default settings, the block that holds an update has no text in it. An interface that renders only text blocks therefore shows nothing between calls. One value of `thinking.display` changes this: `"updates"` populates the progress updates while the blocks that hold reasoning stay empty.

That display value is in beta, and each request must carry the `thinking-display-updates-2026-08-18` beta. On a supported model such as Claude Opus 5.5, the relevant arguments to `client.beta.messages.create` in the Python SDK are:

```python
thinking={"type": "adaptive", "display": "updates"},
betas=["thinking-display-updates-2026-08-18"],
```

With those in place, a thinking block that contains text is a note meant for the screen.